An internal admin screen at a translation agency lets staff configure which model does the work and which stronger model it turns to for guidance. The developer needs an allowlist of model IDs for the form.

The feature behind the screen is Claude Platform's advisor tool (beta, header `advisor-tool-2026-03-01`), which pairs an executor model with a higher-intelligence advisor model. It supports these models:

- Fable: `claude-fable-5-2`, `claude-fable-5-1`, `claude-fable-5`
- Mythos: `claude-mythos-5-2`, `claude-mythos-5-1`, `claude-mythos-5`, `claude-mythos-preview`
- Opus: `claude-opus-5-6`, `claude-opus-5-5`, `claude-opus-5`, `claude-opus-4-8`, `claude-opus-4-7`, `claude-opus-4-6`
- Sonnet: `claude-sonnet-5-6`, `claude-sonnet-5-5`, `claude-sonnet-5`, `claude-sonnet-4-6`
- Haiku: `claude-haiku-5-5`, `claude-haiku-4-5-20251001`

Checking each ID against this list is not enough, because the executor and advisor must also form a valid pair. One such pair is `claude-sonnet-5` as the Messages API request's `model` with `claude-opus-5-6` as the `model` of the `advisor_20260301` tool.